**Q: For the mid-lesson check in a differentiated social studies plan, "circulate and observe" is enough, isn't it?**

It isn't. The Formative Check section of the teacher plan in Anthropic's `k12-lesson-differentiation` skill requires a mid-lesson checkpoint, meaning a specific check during sourcing or analysis work that names its trigger or artifact. The skill states that "Circulate and observe" does not pass.

Its own example shows the expected level of detail: "After students complete the sourcing organizer, collect and scan: if fewer than half identified the author's purpose, pause and model the HAPP frame with a think-aloud before the claim paragraph". Here the artifact is the sourcing organizer, the trigger is fewer than half identifying purpose, and the response is a modeled think-aloud.